**Code review: a one-request timer in the Anthropic Python SDK, and its C# port**

The change under review adds timing to a single Messages API call. Both `logging_middleware` and `timing_middleware` are middleware functions, meaning code that runs before a request is sent and after its response returns.

```python
client = Anthropic(middleware=[logging_middleware])

message = client.with_middleware(timing_middleware).messages.create(
    model="claude-opus-5-6",
    max_tokens=1024,
    messages=[{"role": "user", "content": "Hello, Claude"}],
)
```

**Comment 1: what the timer measures.** The author's description says the timer starts before the log line is printed. It does not. The Python SDK places per-request middleware after the client's own, so the logger wraps the timer. The sequence is the logger's "before" code, the timer's "before" code, the timer's "after" code, and last the logger's "after" code. The logger's work falls outside the timed span. Please correct the description.

**Comment 2: which SDKs share this rule.** Every Anthropic SDK apart from C# appends the added middleware behind the client's middleware. A port to TypeScript or Go keeps the same nesting.

**Comment 3: the planned C# port.** C# does not append. For one request you set an entirely new list of handlers, and that list's order is the execution order. To match the Python behavior, the list needs the logging handler first and the timing handler second.

**Comment 4: the planned Ruby port.** The port notes propose swapping in a custom HTTP client at construction, as Python allows with `http_client` and C# with `HttpClient`. The Ruby SDK does not offer that replacement at client creation. What `Anthropic::Client.new` takes is a `proxy` option.